A market research agent on the Claude API mixes web search with its own functions. Some follow-up requests fail with an error containing `was found without a corresponding ... block`, where `...` is text that varies.

This error concerns a server tool that is still waiting to run, which is the case when its `server_tool_use` or `mcp_tool_use` block has no result block. Something in the follow-up request keeps that tool from running. The error message and the previous `stop_reason` reveal what. Check these cases in order and use the first match:

1. The message ends with ``but no `<name>` tool was provided`` or `is not available after the last message`: the request no longer defines the tool.
2. The previous `stop_reason` was `tool_use`: the user message had content after its `tool_result` blocks.
3. The previous `stop_reason` was `pause_turn`: a user message was added.